The token request for a Claude Managed Agents workload authorization grant (beta, by request) is a form-encoded POST to your token endpoint. The grant JWT travels in `assertion`, with no client ID or secret. `resource` holds the value from your protected resource metadata, and `scope` might be absent. Line breaks are added here for readability.

```http
POST /token HTTP/1.1
Host: auth.example.com
Content-Type: application/x-www-form-urlencoded

grant_type=urn%3Aietf%3Aparams%3Aoauth%3Agrant-type%3Ajwt-bearer
&assertion=eyJhbGciOiJFUzI1NiIs...
&resource=https%3A%2F%2Fmcp.example.com%2Fmcp
&scope=tickets%3Aread
```